Every quarter, an events agency starts another client project, and each project's agenda-drafting tool gets a fresh workspace. The platform owner wants to read the organization-wide policy for those new workspaces and be able to edit it, using an IAM policy that she writes herself.

On Claude Platform on AWS, reading and editing that policy are separate `aws-external-anthropic` IAM actions. `GetAccountWorkspacePolicy` shows the organization's policy for new workspaces. `UpdateAccountWorkspacePolicy` changes it.

The agency is setting up Enterprise Frontier Safeguards (EFS), a beta feature that applies to every request to every model in a workspace where it is turned on. A custom policy for EFS setup should allow both workspace-policy actions, alongside the storage, program and compliance actions, and it allows them on `Resource: "*"`.